The prerequisites for the Claude Cookbook's "Session memory compaction" recipe (January 2026) are split into tools and knowledge. The required tools are Python 3.11 or higher, an Anthropic API key and the Anthropic SDK. The required knowledge is a basic understanding of Claude API usage and message formatting. Although the recipe's instant compaction relies on background threading to summarize long Claude conversations, familiarity with Python threading concepts is listed as helpful but not required.